SEP-986, titled "Specify Format for Tool Names", is a Standards Track proposal for the Model Context Protocol (MCP). It was written by kentcdodds, created on 2025-07-16, and reached Final status. The document is preserved as a historical record of the design as it was accepted, so changes made to MCP after finalization do not appear in it. Anyone who needs the authoritative requirements for MCP tool names should read the current MCP specification and its changelog.